**I've built MCP servers for other clients and lean on sampling and resource subscriptions. Will those carry over to Claude?**

Not yet. Claude implements a subset of the MCP (Model Context Protocol) specification, and these features are currently unsupported:

- Resource subscriptions
- Sampling
- Advanced or draft capabilities

The last item has two exceptions: Skills over MCP and file transfers are not part of that exclusion. For a server that people will use as a Claude connector, avoid building any feature that depends on the unsupported items. If an existing feature relies on sampling or subscriptions, rework it for Claude, which does support tools, prompts, and resources.